Prompt caching on the Claude API places breakpoints with `cache_control`, which a thinking block doesn't accept. Adding it to one returns a 400 `invalid_request_error`:

```text
messages.{i}.content.{j}.thinking.cache_control: Extra inputs are not permitted
```

Move `cache_control` to a block that comes later. The thinking ahead of that block is cached along with it, so the thinking block needs no breakpoint.